Finding out which parties in an M&A or due diligence process are the most engaged, and reviewing buyer activity, are tasks that can be done from Claude in natural language. So can the setup work: creating and managing data rooms, adding content to them, making secure links, and granting or updating access. These tasks are supported by the DocSend connector, listed in the Claude marketplace for Dropbox DocSend.